The skill-creator skill in Anthropic's claude-plugins-official repository sets the baseline, meaning the runs that a revised skill is compared against, according to the kind of job. For a newly created skill, the baseline is always `without_skill`, a run with no skill, and it stays the same across iterations. For an existing skill being improved, Claude uses its judgment about what makes sense: either the original version the user came in with or the previous iteration.